**Q: Our network team wants Claude Code on the company proxy, and our platform team wants it behind an LLM gateway. Aren't those the same thing? Do we have to pick one?**

They are two different configurations, and Claude Code can use both together. A corporate proxy routes Claude Code's traffic through an HTTP/HTTPS proxy server, and you set it with `HTTPS_PROXY` or `HTTP_PROXY`. An LLM gateway is a service that sits between Claude Code and the cloud provider to handle authentication and routing, and you set it with a base URL variable such as `ANTHROPIC_BASE_URL`. You may need one or both if your organization has specific network or management requirements. Once both are configured, run `/status` in Claude Code to check the provider, base URL, and proxy that the session is using.